Having inherited a Claude environment from a colleague who moved teams, an IT administrator at an engineering consultancy finds only a sticky note about its geographic settings. He wants to read the current values from the system itself for his handover notes.

The Claude API's Get Workspace endpoint (beta), `GET /v1/organizations/workspaces/{workspace_id}`, returns them in the Workspace's `data_residency` object. It has three fields: `allowed_inference_geos`, `default_inference_geo` and `workspace_geo`. The example response looks like this:

```json
{
  "data_residency": {
    "allowed_inference_geos": "unrestricted",
    "default_inference_geo": "global",
    "workspace_geo": "us"
  }
}
```

There, `allowed_inference_geos` is `"unrestricted"`, `default_inference_geo` is `"global"` and `workspace_geo` is `"us"`. Those three values belong to the example, so he requests his own Workspace by its ID and copies what its `data_residency` object reports.